An engineer at a small game studio wrote a script that sends Claude one request, pastes the reply into a file and exits. When the result is wrong, nothing happens until he notices and starts over manually.

Claude Code and Computer Use work differently, and their shared design is the model for what he needs. Both use tools extensively, and both run those tools in loops. The loop continues until the agent reaches its success criteria, meaning the conditions that mark the task as done, or until it hits an error.

In practice, Claude Code reads files, updates them and runs tests through tool calls, while Computer Use clicks, types and gets a screenshot back from each call. To follow that approach, the engineer would give Claude tools, state what success looks like, and keep the tool calls going until success or an error ends the run.